**A supervisor's project didn't make the trip**

Nate, a new policy aide, spent most of his time in Claude for Government Web inside a project that his supervisor created and shared with him. He also has some chats on claude.ai and in another AI assistant, and he would like all of it in one place in Claude Desktop.

The web app import in Claude Desktop connected to Claude for Government covers only part of that. It copies his conversations, their attached files, and the projects he created himself, with their instructions and the files he added to them. It can't import projects that other people shared with him, so his supervisor's project won't arrive, and files he added to it stay behind as well. It also can't import anything from claude.ai or from other AI assistants.